**`/diff` with and without the fullscreen layout**

In Claude Code, `/diff` depends on the layout. Under fullscreen, a terminal narrower than 110 columns gets a line asking for a wider one, and nothing opens. Without that layout (`CLAUDE_CODE_NO_FLICKER=0`), the pane opens inline at any width, shaped as a dialog. It shows five file rows at a time around the selected one, which is marked `❯`. Enter displays that file's hunks alone. Escape backs out to the list and then closes the dialog, leaving `Diff dialog dismissed`.